**I've used Claude structured outputs from TypeScript, where the helper transforms my schema. I figured the Java SDK does the same thing to my class. Does it?**

Java handles this differently. Structured outputs make Claude's response follow a JSON schema, and the TypeScript, C#, Go and PHP helpers transform that schema as they prepare it. In Go, that helper is the beta option of passing a struct.

The Java SDK derives a JSON schema from the class that you pass to the request builder's `outputConfig()` method, as in `.outputConfig(ContactInfo.class)`, and then validates that schema locally. It doesn't transform it. If the schema contains a constraint that the Claude API doesn't support, the local validation rejects it. When porting a schema to Java, limit your class to constraints that the API supports.